**Incident write-up: the cleanup job that couldn't free a slot**

*Context.* A platform team manages a Claude Tag Bundle's credentials with a nightly job built on the Claude Tag API, which is in beta and limited to Claude Enterprise organizations. A credential is a secret that Claude Tag applies to Claude's requests to listed hosts.

*What happened.* The job tried to add a credential and received `400` with `credential_limit_exceeded`. Its own records showed 93 credentials, but colleagues had added seven more by hand. The API accepts additions only until the Bundle holds 100, and credentials that people added count toward that total.

To make room, the job deleted an old `bearer` credential that it had created months earlier. That request returned `400` as well, this time with `credential_read_only`.

*Cause.* An administrator had restricted the old credential to certain HTTP methods in claude.ai. The API has no such setting, and a credential that carries a setting the API lacks (a method limit, another port and extra JWT claims are examples) is read-only. Having been created through the API didn't protect it: an edit in claude.ai can make an API-added credential read-only. From then on the API could read it but couldn't update it, delete it or rotate its secret.

*Resolution.* The administrator deleted the credential in claude.ai, where people change and remove read-only credentials, and the addition succeeded.

*Follow-ups.* The job now counts credentials from the paginated `GET /credentials` list instead of its own records, and it checks `read_only` before any update or delete.